The Meeting SDK macOS Guide, a file of the partner-built Zoom plugin for Claude in Anthropic's knowledge-work-plugins repository, names the local SDK package that it was checked against. That package is `zoom-sdk-macos-6.7.6.75900`. It came with `ZoomSDKSample` and native macOS app sources, and the guide records all of this in its validation snapshot next to its notes on docs and API reference coverage.